**How to match `structuredContent` to an `outputSchema` in an MCP tool**

In Model Context Protocol (MCP) specification version 2026-07-28, a tool definition may include an `outputSchema`, a JSON Schema for the value the tool returns in its result's `structuredContent` field. Writing one allows strict validation of responses, supplies types for programming-language integration, steers clients and LLMs toward parsing and using the data correctly, and makes for better documentation and developer experience.

**Step 1: pick the top-level type.** A tool that returns one record suits `"type": "object"`. A tool that returns a collection can use `"type": "array"` with `items` describing each element.

**Step 2: for an object, return every required key.** The `get_weather_data` tool requires `temperature`, `conditions` and `humidity`, so this `result` is valid for it:

```json
{
  "resultType": "complete",
  "content": [
    {
      "type": "text",
      "text": "{\"temperature\": 22.5, \"conditions\": \"Partly cloudy\", \"humidity\": 65}"
    }
  ],
  "structuredContent": {
    "temperature": 22.5,
    "conditions": "Partly cloudy",
    "humidity": 65
  }
}
```

**Step 3: for an array, make the field itself the array.** The `list_users` tool has an array schema whose items each require the strings `id`, `name` and `email`. Its valid `result` reads:

```json
{
  "resultType": "complete",
  "content": [
    {
      "type": "text",
      "text": "Found 2 users: Alice (alice@example.com) and Bob (bob@example.com)."
    }
  ],
  "structuredContent": [
    { "id": "1", "name": "Alice", "email": "alice@example.com" },
    { "id": "2", "name": "Bob", "email": "bob@example.com" }
  ]
}
```

**Step 4: compare types as well as names.** The weather schema declares `temperature` and `humidity` as numbers, so `22.5` and `65` appear unquoted, while the user `id` values are strings and appear as `"1"` and `"2"`.